A compliance reviewer opens a memo explaining why a household's portfolio was changed. She never saw the chat that produced it and needs it to stand alone.

The portfolio-rebalance-review skill in Anthropic's Claude for Financial Advisors plugin is written with such a reader in mind. It treats the rebalance rationale memo as a books-and-records item that other people read without the conversation around it. The output file is written in the advisor's voice or in none, and Claude never appears in it as "I", "me" or "my". The closing chat message is not part of the file and isn't covered by that rule.

Two further instructions apply. Anything the advisor shares with a client is to be run through `/compliance` first. Client portfolio and account data is treated as confidential, so the file includes only what the review needs.